**Q: I've built a few MCP servers now and I keep ending up with generic tools like `send_message` that could clash with other tools. Is there a recommended way around that?**

Put the service context in the tool name. The Python guide in Anthropic's mcp-builder skill (anthropics/skills on GitHub) gives this advice under the label "Avoid Naming Conflicts", with the aim of preventing overlaps between tools. It offers three replacements:

- "slack_send_message" instead of just "send_message"
- "github_create_issue" instead of just "create_issue"
- "asana_list_tasks" instead of just "list_tasks"

In each case the service name comes first as a prefix, and the action follows. The results still match the guide's general rule that tool names be clear, action-oriented and written in snake_case.